`IMeetingService`, declared in `meeting_service_interface.h`, is the Zoom Windows Meeting SDK interface used to join a meeting after authentication. The Zoom plugin for Claude (`anthropics/knowledge-work-plugins`) shows four steps: create the service, register an `IMeetingServiceEvent` listener, fill in a `JoinParam`, and call `Join`. The results of both `CreateMeetingService` and `Join` are compared with `SDKERR_SUCCESS`.

```cpp
#include <meeting_service_interface.h>

SDKError err = CreateMeetingService(&g_meetingService);
if (err != SDKERR_SUCCESS || !g_meetingService) return false;
g_meetingService->SetEvent(new MyMeetingListener());
JoinParam joinParam;
// fill in joinParam
err = g_meetingService->Join(joinParam);
if (err != SDKERR_SUCCESS) return false;
```